Dmitri builds mobile apps and has been sent a Claude Code add-on by a friend. Its description says it runs JavaScript within Claude Code itself, and he wonders how much access that code would have on his workstation.

In a Claude Code plugin, that component is called a mod. A mod runs JavaScript inside Claude Code with the permissions of the user, which here are Dmitri's own. A mod can also start processes, and Claude Code runs those processes outside the sandbox.

His sandbox and permission rules won't fence those processes in, because both cover the tool calls Claude makes and not the code a plugin runs by itself. Installing a plugin also enables it, unless its manifest or marketplace entry sets `defaultEnabled: false` and he hasn't enabled it himself. Dmitri should therefore decide whether he trusts the mod before he installs the plugin.